A request can name a protocol version that the server has never heard of, or one that the server recognizes but deliberately leaves unsupported. Model Context Protocol (MCP) revision `2026-07-28` treats both cases the same way. The server is required (MUST) to reject the request and to tell the client which versions it can handle, and the error that does this is `UnsupportedProtocolVersionError`.